# Code review: beta lists on a fallback credit retry

Fallback credit, a beta on the Claude API, lets an application retry a refused request on another model without paying to cache the conversation twice. The refusal carries `stop_details.fallback_credit_token`, and the retry redeems it. This Python change builds the beta lists for the two requests:

```python
first_betas = [
    "fallback-credit-2026-07-01",
    "fast-mode-2026-02-01",
    "thinking-binding-controls-2026-08-01",
    "context-1m-2025-08-07",
]
# The fallback model is different, so start clean.
retry_betas = ["fallback-credit-2026-07-01"]
```

**Comment 1: don't start clean.** Redemption requires both requests to carry the same betas, and a change of model is no reason to add or drop one. A difference is reported as `body_mismatch`, the same reason used for a changed field or message. Restoring the beta within the token's 5 minutes lets it redeem. Build the retry list by copying the first one.

**Comment 2: two of these drops are allowed here.** On the Claude API, `fast-mode-2026-02-01` is exempt from matching. So is `thinking-binding-controls-2026-08-01`, whose exemption holds everywhere except Amazon Bedrock and Claude Models on Google Cloud (Google managed). If this code moves to the Google managed platform, the retry must omit the fast mode beta.

**Comment 3: keep a credit beta.** The `fallback-credit` and `server-side-fallback` betas are exempt too, so the two requests can use different ones. The retry still has to send one.

**Comment 4: delete the context beta.** `context-1m-2025-08-07` isn't on the exempt list, and it does nothing on a model with a 1M-token context window. For such models, remove it from both requests.

```python
first_betas = [
    "fallback-credit-2026-07-01",
    "fast-mode-2026-02-01",
    "thinking-binding-controls-2026-08-01",
]
retry_betas = [b for b in first_betas if b != "fast-mode-2026-02-01"]
```